Sparklines and embedded charts are visual features that Claude can add next to key metrics in a spreadsheet, making trends visible without scanning rows. In Claude Academy's inherited-spreadsheet example, Claude put sparklines in a "Trend" column: line sparklines for customer counts, column sparklines for revenue, and line sparklines with high/low markers for margins. It also added a "vs Q1'24" column showing growth from that baseline quarter.